Suppose a remote Model Context Protocol (MCP) server named `example-mcp` exposes many tools, and a Claude Messages API application should have access to a chosen few. With the beta MCP connector, the approach is to turn everything off by default and then turn each wanted tool on by name. Both steps happen in one object added to the request's `tools` array:

```json
{
  "tools": [
    {
      "type": "mcp_toolset",
      "mcp_server_name": "example-mcp",
      "default_config": {"enabled": false},
      "configs": {
        "tool1": {"enabled": true},
        "tool2": {"enabled": true}
      }
    }
  ]
}
```

This object is an MCPToolset, and the arrangement is called allowlisting.